Two bugs shipped in the same release of a wedding-planner itinerary app, but only one made noise. The app calls Claude Models on Google Cloud (Google managed) and labels each request with the planning agency behind it. Bug one garbled the label for some agencies, and those calls failed with `400`. Bug two pulled well-formed but outdated labels from a cache, and those calls returned itineraries.

The label is a user profile ID, which identifies an end customer and goes in the `anthropic-user-profile-id` header, not the request body. This platform answers a malformed ID with a `400`, which accounts for the first bug. The absence of an error doesn't confirm that an ID matches one of your user profiles, so the second bug could pass unnoticed. The fix is to send only IDs of user profiles the team created, from Google Cloud projects it linked.